An office manager at an architecture studio keeps her work in documents and spreadsheets saved on her laptop. She has never written a line of code, and she wants an AI that can work with those files and carry a job through by itself.

Anthropic's product for this is Claude Cowork. It gives Claude access to a user's local files and lets it complete tasks autonomously. Anthropic describes it as offering "agentic capabilities for non-technical knowledge work," which matches her position: the work is knowledge work, and she is not an engineer.

One example of a non-engineering role using it comes from Blank Metal, an AI-native engineering firm of 30 people. Its Chief Revenue Officer, Elli Rader, told Anthropic that she used Claude Cowork to build tools for business development and scheduling, and that it is the firm's primary tool for daily tasks.